**Q: If I block a channel name in Claude Tag, can a teammate get around it just by inviting @Claude?**

An invite doesn't override the block. When a Slack channel's name matches an entry in Claude Tag's **Blocked channel patterns** list, Claude won't read or respond there even if someone adds it. The exception is some Slack Enterprise Grid setups, where a blocked pattern shouldn't be your only control.

Your teammate will see one thing: when Claude is added to a blocked channel or @-mentioned in it, it posts a notice that an admin has blocked it there. Otherwise it stays silent. In a Slack Connect channel, meaning one shared with another company, Claude doesn't post that notice.